**Q: Patent chart colors in /claim-chart: which is which?**

The /claim-chart skill in the litigation-legal plugin (Anthropic's claude-for-legal repository) colors spreadsheet cells by their state. Patent mode, which maps the elements of a patent claim against a target such as an accused product or prior art, uses four colors:

- White: `mapped`
- Yellow: `construction-dependent`, `partial`, or DOE (doctrine of equivalents)
- Orange: `needs-evidence`
- Red: `not-found`

Yellow is the only color shared by several states, so a yellow cell may be construction-dependent, partially mapped, or resting on DOE. Civil mode uses the same four colors with a different set of state names.